# Design note: which Claude Code tools depend on plan and provider

A team that writes shared Claude Code workflows should know which built-in tools vary with the plan or the platform, because a workflow that relies on one of them won't be usable by every member.

**Cloud scheduling.** `RemoteTrigger`, the tool behind `/schedule`, creates, updates, runs and lists cloud scheduled tasks (previously named routines) on claude.ai. It needs a Pro, Max, Ultra, Team or Enterprise plan and isn't offered on Amazon Bedrock, Claude Platform on AWS, Google Cloud's Agent Platform or Microsoft Foundry. An organization policy can also remove it. From v2.1.317, Claude needs permission to create, change or run a task.

**Notifications.** `PushNotification` delivers a desktop notification from a local session, and a phone push with Remote Control or in a cloud session. On those same four platforms, local sessions don't have the tool by default.

**Account listings.** `ListPlugins` and `ListSkills` show the plugins and the skills enabled for your claude.ai account. Both call for a cloud session or the desktop app, and both are unavailable on third-party providers.

**Publishing.** `Artifact` publishes an HTML file to claude.ai as an artifact, meaning a private, interactive page. It requires `/login` authentication and a Pro, Max, Ultra, Team or Enterprise plan. You can share the page with a public link, or inside your organization on Team and Enterprise plans. On those two plans, an Owner has to enable public sharing.

For a workflow that schedules a report, publishes it and sends an alert, list these conditions beside each step so that members can tell which steps apply to them.